Receiving raw YUV video frames in the Zoom Video SDK for Windows requires a class with two overridden methods. One is given each frame as a `YUVRawDataI420*` and does the processing; the other is given a `RawDataStatus` and reacts when the raw data turns on or off.

```cpp
void onRawDataFrameReceived(YUVRawDataI420* data) override { /* Process frame */ }
void onRawDataStatusChanged(RawDataStatus status) override { /* Handle on/off */ }
```

Per the Windows API reference in the Zoom plugin, the class that holds these overrides derives from `IZoomVideoSDKRawDataPipeDelegate`.